**The basic interactive workflow in Claude Code Action v1.0**

The basic interactive workflow is the Claude Code Action setup that responds to @claude mentions. Migrating it from v0.x to v1.0 involves removing the `mode: "tag"` line and moving the old inputs `max_turns`, `custom_instructions` and `allowed_tools` into a multi-line `claude_args: |` block, one flag per line. The result in the migration guide is:

```yaml
- uses: anthropics/claude-code-action@v1
  with:
    anthropic_api_key: ${{ secrets.ANTHROPIC_API_KEY }}
    claude_args: |
      --max-turns 10
      --append-system-prompt "Follow our coding standards"
      --allowedTools Edit,Read,Write
```